GeneCore is the gene collection, or Core, in the Amass Connector, a life sciences connector for Claude. According to the listing, it contains 42K+ human genes. These are enriched with target intelligence, druggability, clinical evidence, tractability, DepMap essentiality and safety liabilities, and they carry cross-links to drugs, trials and publications.